# Timeline: Claude Code and auto mode at Nuro, Gusto and Garner Health

Auto mode is the Claude Code setting in which a classifier evaluates each action in place of a manual approval prompt. These events come from Anthropic's account of three companies that use it.

**Late 2025.** Nuro, a physical AI company developing universal Level 4 autonomous driving technology, adopted Claude Code.

**Since December.** Martin Emde of the AI Dev Tools team at Gusto, an SMB technology company, had kicked off 2,425 Claude Code sessions by the time of the article, with auto mode as his daily driver. Gusto's move to auto mode began as a proactive security upgrade, after Emde had watched permission fatigue slow the team down.

**February.** Garner Health, a healthcare technology company, rolled out Claude Code to all 550 employees across every function.

**By March.** Claude Code was the most popular agentic coding tool at Nuro.

**Before auto mode shipped.** Nuro staff software engineer Kai Zhou started prototyping an internal stand-in. His hook sent each pending action to a small model, auto-approved the routine 90 percent of the time, and routed anything sensitive to Slack for a human to review. He shelved the side project when auto mode shipped.

**Since mid-May 2026.** Roughly 10% of session transcripts included an auto mode denial, in the analysis by Emde's own team at Gusto.

**August 7, 2026.** Anthropic published "Running auto mode in production," written by Molly Vorwerck, on how the three companies' teams use auto mode to balance speed and safety in production.